**Q: Any reason to override my HTTP library's default User-Agent when my app polls Claude usage and cost data?**

Yes. Anthropic recommends that integrations with the Usage and Cost Analytics API (beta) set their own User-Agent header, because it helps Anthropic understand usage patterns. The example format holds an app name, a version and a URL:

```text
User-Agent: YourApp/1.0.0 (https://yourapp.com)
```

Substitute your own values. This header is a recommendation, and it comes in addition to what every direct HTTP request must carry: `anthropic-beta: analytics-usage-cost-2026-08-24`, `anthropic-version` and your credential.